Windsor.ai for YouTube & Video, a read-only analytics plugin in the Claude marketplace, can show the retention curve of a video. It can also compare competitor YouTube channels. That comparison has two conditions attached: the channels are public, and they are ones that the user follows.